Reading an artifact version's metadata and downloading its content are separate operations in the Claude Compliance API. A caller needs the same input for either one, the ID of the artifact version, which fills the `artifact_version_id` path segment. Metadata comes from the shorter path below, while content comes from the path ending in `/content`.

```
GET /v1/compliance/apps/artifacts/{artifact_version_id}
GET /v1/compliance/apps/artifacts/{artifact_version_id}/content
```

Together, this pair of GET endpoints makes up the API's Artifacts resource.